Olu reviews code for two servers at a travel company. One requires agents to sign in, and the other is open to anyone. Both give out itinerary identifiers, and both let whoever presents an identifier edit the itinerary. He suspects the two cases need different treatment.

They do, according to the non-normative tool-design guidance in the Model Context Protocol (MCP) specification, version 2026-07-28. These identifiers are state handles: strings that a creation tool returns and later tool calls pass back.

For an authenticated MCP server, a handle is a name, not a capability. The server should validate the caller's authorization against the handle on every call, so Olu asks for that check on the signed-in server.

For an unauthenticated MCP server, the handle is necessarily a bearer token, meaning that holding it grants access. It should be generated with sufficient entropy, for example as a UUIDv4, and given a bounded lifetime.